Customer reviews for a camping-gear shop are sorted into categories by a small open-source plugin. Its author prefers a Claude Haiku model, wants snappy responses, and cannot predict which cloud each shop owner will run it on.

The effort parameter controls how many tokens Claude spends, and `low` is the level for simple or speed-sensitive tasks. Claude Haiku 5.5 is the only Claude Haiku model listed for effort, and it appears in every cloud platform's list. For the Messages API, that covers Amazon Bedrock, Amazon Bedrock (bedrock-runtime), Claude Platform on AWS, both Claude Models on Google Cloud offerings and both Microsoft Foundry hostings. It is also in each Managed Agents list: Amazon Bedrock, Claude Platform on AWS and Claude Models on Google Cloud (Anthropic managed).

The plugin can target Claude Haiku 5.5 and set `output_config.effort` on each Messages API request, after testing the level on real reviews.